Technicians at an elevator maintenance firm ask an assistant what went wrong on the monitoring server overnight. The log tool returns plain text, and the developer assumes she must convert it to JSON and trim it herself before Claude can use it.

The data filtering pattern of programmatic tool calling works on plain text directly. Claude writes Python that calls her `fetch_logs` tool inside a code execution container, using tool version `code_execution_20260120` or later:

```python
server_id = "srv-01"
log_text = await fetch_logs({"server_id": server_id})
errors = [line for line in log_text.splitlines() if "ERROR" in line]
print(f"Found {len(errors)} errors")
for error in errors[-10:]:  # Only return last 10 errors
    print(error)
```

The code splits the text with `splitlines()` and keeps lines containing "ERROR". It prints only the count, `len(errors)`, and the last 10 entries, so the log is filtered before it reaches the model's context window.